Marta runs operations at a small logistics firm and is having Claude adapt a Cowork plugin for her team. She told Claude at the start that sprints last two weeks, and she wonders whether it will ask her again, or quietly guess the things she never mentioned.

The cowork-plugin-customizer skill, in Anthropic's knowledge-work-plugins repository, covers both cases in Phase 3, "Complete Todo Items." When the user's free-form input from Phase 0, or the company-internal knowledge MCPs searched in Phase 1 (chat, documents, email), gave a clear answer, Claude applies the change directly without confirmation. Otherwise Claude asks, using the AskUserQuestion tool. The skill tells Claude not to assume that "industry standard" defaults are correct. So Marta's sprint length goes in without a second question, while an unmentioned estimation scale becomes a question to her.